**Q: What does Claude Code do when my MEMORY.md index gets too big, and do my HTML comments count toward the warning?**

Two consecutive releases changed this. MEMORY.md is the memory index, and it has a read limit. Since Claude Code 2.1.210, a memory write that leaves the index over that read limit produces an explicit error instead of silent truncation. Claude Code 2.1.211 then refined the memory index over-limit warning so that it measures only loaded content. Frontmatter and HTML comments are excluded from that measurement, so from 2.1.211 your HTML comments do not count toward the warning.